**Serializer emits `[]` for unset lists, and agent creation fails**

*My config templates default every list to empty. Surely `"blocked_domains": []` just means "block nothing" for `web_search` in Claude Managed Agents?*

It doesn't. An empty `blocked_domains` or `allowed_domains` list on a `web_search` or `web_fetch` entry is rejected with a 400 `invalid_request_error`. "No restriction" has two valid spellings: leave the field out, or send `null`. Change the template so that an unset list is omitted, as here:

```json
{ "type": "web_search", "name": "web_search", "enabled": true }
```

This version is also accepted:

```json
{ "type": "web_search", "name": "web_search", "enabled": true, "blocked_domains": null }
```

Either form only removes the tool's own filter. An organization's domain restrictions in the Console, and `allowed_hosts` under `limited` networking, still apply.